Thinking block clearing, requested as `clear_thinking_20251015`, governs which `thinking` blocks from earlier assistant turns are preserved, and it overrides whatever the model would do by default. Preserving more blocks supports reasoning continuity; clearing harder frees context space. A single assistant turn may contain several content blocks, as happens with tool use, and several thinking blocks, as happens with interleaved thinking. The strategy is part of the Claude API's context editing beta.